# Incident review: the style guide that the agent never opened

**System.** A self-hosted Claude Managed Agents server with web tools enabled, so agents can use `web_search` to search and `web_fetch` to read pages through the inference provider.

**What happened.** An editing agent was meant to check drafts against an online style guide. Its author had put the guide's address in the system prompt and repeated it in a file. The agent could not fetch the page. The author then had an MCP tool return the same address, and the page still could not be fetched.

**Cause.** All three placements are ones that `web_fetch` does not accept. A URL that shows up only in a system prompt, a file or an MCP tool result is off limits to the agent. Fetchable URLs come from user messages, custom tool results, search results and pages that were already fetched. The MCP attempt failed because custom tool results count and MCP tool results don't.

**Fix.** The application now sends the style guide's URL in the user message that asks for the edit.

**Follow-up items.**

1. Budget for the new reads. Every fetch brings one additional model request, and the inference provider charges the operator for it, so a session that reads the guide costs more than one that doesn't.
2. Decide whether reads need sign-off. If the team wants someone to approve web activity first, Claude Managed Agents permission policies can require approval before the agent searches or fetches.